Before connecting an AI assistant to the household's spending records, a retired bus mechanic wants to know exactly which actions it will be given. Can it only look things up, or is there also a way for it to change entries?

The listing for the Tiller plugin in the Claude marketplace answers this by naming its tools, the operations that the plugin makes available to Claude. The plugin gives Claude access to the transactions in a user's Tiller spreadsheet, and it provides four tools:

- `list_categories`
- `list_spreadsheets`
- `query_transactions`
- `update_transactions`

Two of the names begin with "list", one for categories and one for spreadsheets. The other two concern transactions: `query_transactions` and `update_transactions`. The mechanic can see from that last name that the Tiller plugin's tool set includes an update tool alongside the list and query tools.